**How sec-default protects an organization's tools, commands and agents**

The sec-default mod is a plugin built into Claude Code whose function hooks sit outermost in the hook chain. Plugins that a person installs run in the `user` tier, between the organization's `prepend` and `append` tiers. For an event, sec-default can pass it down the chain with `next(e)`, or continue past the user tier with `next.to(e, "append")`, which skips a person's plugins.

At `tool.describe`, `command.describe`, `agent.offer`, `agent.spawn` and `agent.report`, the choice depends on the subject's pinned `e.provider.tier`. A subject from `prepend` or `append` (a policy-installed plugin, the managed folder, a policy MCP server) continues past the user tier. One provided by `user`, `builtin` or `core` passes. A person's plugin thus cannot rewrite or consume the report of an organization's agent, or of a fork of the organization's skill or command.

Two cases escape the `agent.report` hold. A fork of an organization's agent reads as `core`, so its report passes. A forked skill or command carries that skill's or command's `provider`, so a person's own skill or command whose `agent:` names an organization's agent reads as `user` and is not skipped past the user tier.

`tool.offer` applies the same provider test and adds checks by name. When there is no policy to read, or the hook fails before passing the tool on, every tool continues past the user tier. The policy is read through the memo, and a loop keeps each answer until a mod calls `$.ui.invalidate("tool.offer")`, which runs the hook as the first ask did.